**Writing a logger that shows which commands Claude ran in its sandbox. What does the response look like, and is the final answer first or last?**

The answer text comes last. When a Messages API request uses the code execution tool, for example `code_execution_20250825` with `claude-opus-5-6`, the response interleaves `server_tool_use` blocks with their tool result blocks, and Claude's text follows them. Each `server_tool_use` block is a command that Claude ran, so those are the blocks your logger wants.

Record one more thing: the top level of the response includes a `container` object that identifies the sandbox. Its `id` can be reused across requests, which lets a later request run in the same container. To look at the whole structure in the Python SDK, print the `response` returned by `client.messages.create`:

```python
print(response.to_json())
```